# Review comments on a team's Claude Code cheat sheet

The draft under review:

```
/review extreme --fix   thorough bug check
/security-review        scans the whole repository
/setup-vertex           pick it from the / menu
/skill-doctor           works on any version
/scroll-speed           use it in the JetBrains terminal
```

**Line 1.** `extreme` is not an effort level. `/review` shares its levels with `/code-review`: `low`, `medium`, `high`, `xhigh`, `max`, and `ultra`. Please list the full flag set too, which is `--fix`, `--comment`, `--include-nits`, `--include-pre-existing`, and `--max-findings n|all|default`.

**Line 2.** The scope is overstated. `/security-review` analyzes the diff between the current branch and origin's default branch, looking for vulnerabilities such as injection, auth issues, and data exposure. Add a warning that it needs an `origin` remote.

**Line 3.** New teammates may not find it there. The menu hides `/setup-vertex` until `CLAUDE_CODE_USE_VERTEX=1` is set, so tell them to type the whole name. Say what it does as well: an interactive wizard configures authentication, project, region, and model pins for Google Cloud's Agent Platform. First-time users can reach the same wizard from the login screen.

**Line 4.** Two requirements are missing, namely Claude Code v2.1.252 or later and feature-flag fetching. A better description is that it reports each skill's context cost and how often the skill is used, which helps identify skills to turn off.

**Line 5.** This advice is wrong, because `/scroll-speed` is not available in the JetBrains IDE terminal. It changes mouse wheel scroll speed interactively and is limited to fullscreen rendering.